"Would switching between Claude Fable 5.2 and Claude Mythos 5.2 save us anything?" The question comes from a product manager whose wedding-speech drafting app needs long drafts to finish streaming sooner, and who is filling in a cost spreadsheet with one row for each model.

The feature being budgeted is fast mode, which runs the same model with a faster inference configuration when a Messages API request sets `speed: "fast"`. Both rows get identical numbers. Claude Fable 5.2 and Claude Mythos 5.2 each cost $16 USD / MTok for input and $80 USD / MTok for output, where MTok means one million tokens. A month with 3 million input tokens and 1 million output tokens comes to $128 on either model, before prompt caching or data residency multipliers.

Claude Models on Google Cloud (Google managed) is the exception, since Google Cloud sets the fast mode price on that platform.